**Q: Building a plain back-and-forth chat with Claude in C#, nothing beta. How many namespaces must I import for choosing a model, writing both sides of the conversation and reading the text that comes back?**

One namespace supplies all of those types. In the Anthropic C# SDK, the non-beta request and response types used with `client.Messages.*` are gathered in `Anthropic.Models.Messages`:

```csharp
using Anthropic.Models.Messages;
```

That line gives you `Model` for the model, `UserMessageParam` and `AssistantMessageParam` for the user and assistant messages, and `ContentBlock` and `TextBlock` for content. The non-beta `MessageCreateParams` request type arrives with it too. The client class is the exception: `AnthropicClient` comes from the root namespace, so the file that creates it also needs `using Anthropic;`.